**Q: We lose a lot of people halfway through our application form. Does the Zoom plugin for Claude have anything aimed at that, and what does it recommend?**

Yes. The Form Completion Assistant guide in the partner-built Zoom plugin (in Anthropic's knowledge-work-plugins repository) is written for this situation. It describes the problem as high form abandonment rates, caused by complexity, confusion or a lack of confidence in data entry. Its proposed solution is to implement the Zoom Cobrowse SDK, which lets a support agent give real-time visual guidance on the form while privacy masking protects sensitive customer data. Masking means that selected fields are hidden from the agent. For further reading, the guide lists two related skills: the Zoom Cobrowse SDK and Customer Support Co-Browsing.